**Our Claude Tag plugins are only a few small files, so keeping them in our giant monorepo shouldn't hit any size limit, right?**

It can. The limit applies to the repository, whatever the size of the plugins inside it. When you register a GitHub repository as a plugin marketplace for Claude Tag and click **Create**, the whole repository downloads as one archive by default. The same download happens on every sync after that.

That archive can't be larger than 512 MiB. A repository whose archive is over that size, such as a large monorepo, is rejected even when its plugins are small. A smaller repository dedicated to the plugins avoids the problem.